Living World Kit Lite for RPG Maker, a Claude plugin by oasis-b, comes with three kinds of content. The first is Living World Lite, which runs on the user's computer. The second is a skill named rpg-maker-project. The third is a set of five slash commands, which are commands written with a leading slash: `/bug-hunt`, `/explain-map`, `/plugin-audit`, `/trace` and `/world-map`.